**`CLAUDE_CODE_FORK_SUBAGENT`**

`CLAUDE_CODE_FORK_SUBAGENT` is the environment variable that controls fork mode in Claude Code. Fork mode is on by default and lets Claude start forks on its own. Setting the variable to `0` turns fork mode off, which is useful when, for example, you want to let Claude wait for a subagent.

```bash
export CLAUDE_CODE_FORK_SUBAGENT=0
claude
```